**Is anyone studying what Claude for Teachers does for teachers in a real district?**

Anthropic said on August 28, 2026 that it would pilot an evaluation of Claude for Teachers that fall in the Detroit Public Schools Community District. The plan was to work closely with teachers there and study the impact on educator wellbeing and practice. Anthropic presented the Detroit pilot as part of its broader efforts in education, which it describes as focused on supporting teachers and improving learning outcomes for students.